**Why a moderation demo can break down at volume**

A moderation system may decide one way on an ad today and another way on a rerun, justify rejections only with free-form generated prose, and absorb policy updates as prompt edits that nobody can properly review. The Claude Cookbook's content moderation guide, "Content policy enforcement with Claude", ties these three failures to one design, which it labels prompt-based verdicts: the policy is pasted into a prompt and Claude is asked to decide. That build is adequate for a demo but troublesome in production.